**How the `/pre-meeting` skill assembles meeting history from Zocks**

In Anthropic's Claude for Financial Advisors plugin, the `/pre-meeting` skill draws past-meeting context from a meeting-intelligence tool such as Zocks. According to the skill, Zocks offers no "prep" endpoint. The Zocks MCP, the interface Claude calls, returns only atomized reads: contacts, meetings, per-meeting AI results and insights. The finished brief produced in Zocks's own product UI is not exposed, so Claude is told to build the picture itself.

1. **Anchor on the CRM household.** The skill says Zocks has no household object; a household there is "the people who usually meet together." The CRM's household record is the book of record, and meeting data only colors it.
2. **Fan out.** Resolve the household's contacts, list their past meetings, and pull AI results and summaries per meeting.
3. **Start small.** The default is summary-first: summaries for the last 1-2 meetings. A full extraction fan-out over more meetings is a deeper, slower pass, and Claude asks the advisor before spending that latency.
4. **Choose the right layer.** AI results and summaries take precedence over the raw transcript, which is reserved for cases that need the client's words verbatim, such as a direct quote.
5. **Dedupe.** Extractions repeat near-duplicate household and financial detail from meeting to meeting, and a long-standing household can return dozens of results. Claude collapses them into one current picture.
6. **Reconcile.** Each extraction is checked against the CRM; no single meeting's extraction is treated as authoritative.

When the tool isn't connected, or more commonly returns no contact or meetings for the household, Claude uses what the CRM logged from prior meetings. A manual paste or upload is used only if neither is available.